**We have no Anthropic API key in our Google Cloud setup. What credential does Create External Key take there?**

On Google Cloud (Anthropic managed), the request is authenticated with a Google access token instead of an Anthropic API key. The token goes in the `Authorization` header as a bearer token, and gcloud can print it inline:

```bash
-H "Authorization: Bearer $(gcloud auth application-default print-access-token)"
```

The header has the same shape as the one used with `api.anthropic.com`, `Authorization: Bearer $ANTHROPIC_API_KEY`, but its value comes from gcloud. Attach it to a POST to `https://claude.googleapis.com/v1/projects/$ANTHROPIC_GOOGLE_CLOUD_PROJECT/locations/global/claudeOrganization/invoke/v1/organizations/external_keys`. That is the beta Claude API endpoint that creates an organization-owned CMEK config identifying a KMS key.